A detection engineer has a specific worry about generated automations. Each step has to reference an identifier, and he suspects that a file could look finished while holding made-up values or blanks for him to fill in later.

The CrowdStrike Falcon Fusion plugin's listing in the Claude marketplace addresses this directly. In Falcon Fusion, action IDs are hex values that are discoverable only via live API search. The listing therefore states that the plugin "never uses placeholders or guessed values." When he describes a workflow, Claude searches the action catalog for the right platform actions and resolves their IDs and parameters before writing the YAML. The listing presents this as part of the discipline that the plugin enforces to prevent common failures.